The person who supports the computers in a small biology department is asked to set up a new AI research tool. Before agreeing, he wants to know which operating systems it runs on and how the scientists will interact with it.

Claude Science, from Anthropic, is a standalone application for macOS and Linux. It runs a local daemon, a background program on the machine where it is installed, and its user interface appears in the browser. Anthropic compares this to a Jupyter notebook: the model is the same, but in Claude Science the agent is driving. So the setup he should plan for is an installation on a Mac or a Linux machine, with each scientist using a browser to reach the interface. Researchers who already know Jupyter will recognize the arrangement.